Sometimes a developer needs to run Claude API requests in a browser on their own machine while building or troubleshooting with the Anthropic TypeScript SDK (`@anthropic-ai/sdk`). A credential in webpage code can be copied by anyone who opens the page and used for whatever it permits, so the key for this work should be limited in reach and lifetime. Limit the reach by tying it to a single workspace without production data. Limit the lifetime by choosing a short key expiration during creation. The credential that fits is a workspace-scoped Developer API key.